**Q: I'm designing a public helper for the Anthropic Python SDK. What design rules should I check it against before it ships?**

CLAUDE.md in anthropics/anthropic-sdk-python gives three that apply directly. First, there is one way to do each thing, so don't add a second public function or parameter that does what an existing one already does. Second, take the object rather than its id: when the helper needs data that the caller already holds as an object, the parameter is that object, because accepting only the id forces the helper to fetch the same thing again. Third, settle the parameter names before the helper ships, since keyword names are part of the public contract.